**So HubSpot uses Claude in more than just engineering, correct?**

Correct. The HubSpot case study describes three groups, each using Claude differently. Engineering uses Claude Code for development work and connects it to HubSpot's infrastructure through the Model Context Protocol (MCP). Marketing relies on Claude projects and artifacts to centralize campaign context and to create content faster. Customer success managers turn to Claude when preparing for customer conversations and when generating personalized follow-ups. Claude therefore supports engineering, marketing and customer success across HubSpot's organization.